**A copy script that finds no secrets to copy**

A developer on a restaurant-reservation bot wants to duplicate the bot's stored logins for a staging setup. His plan is to read each one through the API and write the values elsewhere. The reads succeed, but the secret values are missing.

That is how Claude Models on Google Cloud (Anthropic managed) behaves. The Google Cloud IAM permission `vaults.get` authorizes listing and reading the credentials held in a vault:

```
GET /v1/vaults/{vault_id}/credentials
GET /v1/vaults/{vault_id}/credentials/{credential_id}
```

Even the read-only role `roles/claude.viewer` holds `vaults.get` and can make both calls. The service never returns a credential's secret fields, so moving up to `roles/claude.user` or `roles/claude.admin` would not reveal them. The script can use these routes to see which credentials exist. Creating credentials in the staging vault is a different operation that needs `vaults.update`, held by User and Admin.